Your own mounted input files show up when you list a Managed Agents session's files by scope, so a download loop should not try to fetch every entry it sees. In the Anthropic Java SDK, filter the results of the session-scoped `client.beta().files().list` call before downloading. The guard is one line built on `downloadable()`: `if (!entry.downloadable().orElse(false)) continue;`.

```java
var page = client.beta().files().list(FileListParams.builder()
    .scopeId(session.id())
    .addBeta("managed-agents-2026-04-01")
    .build());
for (var entry : page.autoPager()) {
    if (!entry.downloadable().orElse(false)) continue; // mounted files are listed too
    try (var download = client.files().download(entry.id())) {
        Files.copy(download.body(), outDir.resolve(entry.id()), StandardCopyOption.REPLACE_EXISTING);
    }
}
```